**Fields for a `github_repository` resource? Claude Managed Agents, Ruby gem.**

Set `type: "github_repository"` and three more fields. The `url` field holds the repository address, for example `"https://github.com/org/repo"`. The `mount_path` field says where the repository is mounted in the session, for example `"/workspace/repo"`. The `authorization_token` field carries a GitHub token, for example `"ghp_your_github_token"`. The finished hash is one entry in the `resources:` array of `client.beta.sessions.create`, the call that starts a Managed Agents session for an existing agent.

```ruby
repo = {
  type: "github_repository",
  url: "https://github.com/org/repo",
  mount_path: "/workspace/repo",
  authorization_token: "ghp_your_github_token"
}

session = client.beta.sessions.create(
  agent: agent.id,
  environment_id: environment.id,
  async_tools: {type: "enabled"},
  resources: [repo]
)
```